**feature-risk-assessment: what a `verify` tag signals**

The feature-risk-assessment skill, from the product-legal plugin in Anthropic's claude-for-legal repository, labels citations with tags that record their origin. Two of the tags contain the word `verify`: `[web search — verify]` and `[model knowledge — verify]`. According to the skill, citations tagged this way carry higher fabrication risk and should be checked first. Claude is told never to strip or collapse the tags, because the decisionmaker needs to see which citations to verify first.